A blocklist made only of parent label GUIDs will miss files that were given a sublabel, since a file names just the Microsoft Purview label that was applied. An organization using the beta file checks of Claude Enterprise Inference hooks therefore puts every sublabel's GUID on the list too. Its AI security server then matches that list against each `label_id` in the file frame's `labels`, which has up to 16 labels, and denies the upload when one matches. This comparison is the handling for the `sensitivity_labels.type` answer `found`.